Kenji's nightly job copies his organization's telemetry export settings into a configuration database. To decide when it has everything, the job counts the entries in each reply and guesses that a short batch must be the final one.

No guessing is needed with the Claude API's List Telemetry Destinations endpoint, `GET /v1/organizations/telemetry_destinations`. Its response has two fields. `data` is an array of TelemetryDestination objects, the destinations on the current page, with the newest first. `next_page` is either a string cursor for the following page or null, and null marks the last page.

So Kenji's loop saves the contents of `data`, then inspects `next_page`. A string means he should request again with that value as the `page` query parameter. A null means the listing is complete and the job can finish.